Search, details, read and write are the four endings that follow the prefix `stripe_api_` in the tool names of one Claude marketplace connector. Written in full, the names are `stripe_api_search`, `stripe_api_details`, `stripe_api_read` and `stripe_api_write`. No other tool among the connector's 11 starts with that prefix. All four belong to the Stripe Model Context Protocol (MCP) server, which defines the tools of the Stripe connector for Claude.